**Q: Surely the Claude Console would block me from reselecting an EFS bucket whose IAM roles are gone? I figure a successful save means it works.**

**A:** A successful save isn't proof. With Enterprise Frontier Safeguards (EFS, in beta), on Claude Platform on AWS or when your roles have fixed names (such as `anthropic-efs-ingest`), Anthropic doesn't check a **Draining** bucket before the save. **Draining** is the status of a bucket that a workspace once used and none uses now. The save can therefore succeed even though Anthropic can't write to the bucket.

Once the roles are removed, don't select that Amazon S3 bucket for a workspace until they're back. With Terraform, a later apply re-creates them. With CloudFormation, redeploying the template doesn't restore access, so contact your Anthropic account team first.